A simple Claude Code status line showing only the model name and the context percentage doesn't require a script file on disk. A one-line shell command written straight into the settings is enough, for instance a call to the JSON parser `jq` that reads `.model.display_name` and `.context_window.used_percentage` from the input. This works because Claude Code executes the `command` field of `statusLine` in a shell:

```json
{
  "statusLine": {
    "type": "command",
    "command": "jq -r '\"[\\(.model.display_name)] \\(.context_window.used_percentage // 0)% context\"'"
  }
}
```